**A thinking type that no other model takes**

Falling back from Claude Sonnet 5.5 to `claude-sonnet-5` in your own code can require a change to `thinking`. Replacing the type with one the new model accepts makes the retry valid, but a fallback credit token doesn't survive that edit. Leaving the field out preserves the token, provided the declined request had sent the beta `server-side-fallback-2026-07-01`. The value that forces this choice, exclusive to Claude Sonnet 5.5, is `thinking: {"type": "between_tools"}`.